For months, a florist network's bouquet-description plugin carried a bad check result with no visible effect, and the developer concluded that results could be ignored. She now wants her tooling to detect that state automatically.

It cannot be detected that way. No field of the Plugins API shows whether content scanning is on. Unless she knows that it is off, she should treat a result other than `pass` or `warn` as blocking the version and act on it.

When scanning is known to be off, a scan normally blocks nothing, and she can go on with the version. The stored result does not go away, though. If someone turns content scanning on later, that result counts from then on, so a version with a `fail` on record becomes blocked at that point.